**An omitted `permission_policy` on `anthropic_beta_agent`**

On `anthropic_beta_agent`, a `permission_policy` left out of a toolset has meant the default since Anthropic Terraform provider 0.2.0 (2026-12-15). The default is `always_allow` for `agent_toolset_20260401` and `always_ask` for `mcp_toolset`. A tool listed in `configs` takes the policy of its toolset's `default_config`, while nothing changes for the tools of a `configs` that the configuration leaves out. Before 0.2.0, a deleted line stayed in force, and a later edit to `tools` reset the policy without the plan saying so.